For a pull request that modifies critical authentication or API files, a security-focused prompt can direct Claude like this:

```
Please provide a security-focused review with emphasis on:
- Authentication and authorization flows
- Input validation and sanitization
- SQL injection or XSS vulnerabilities
- API security best practices
```

The prompt ends with "Post detailed security findings as PR comments." The allowed tools are `mcp__github_inline_comment__create_inline_comment` and `Bash(gh pr comment:*)`. This setup is Claude Code Action's "Review Critical Files" example in `docs/solutions.md`.